**Entra ID sign-in flow and app registration for Claude Code**

**Entra ID sign-in flow** is the Enterprise Admin Console field that decides what app registration Claude Code 2.1.345 and later needs for in-app Entra ID sign-in. With `device-code` or an empty value, there is nothing more to register, but the app registration must have **Allow public client flows**, which Claude Desktop also needs. With `browser`, nothing new is required either, since Claude Code uses `http://127.0.0.1/callback`, the redirect URI already registered for Claude Desktop. The `broker` value is a separate case that depends on allowing browser sign-in.